`financial-statements`, a skill in the finance plugin of Anthropic's `knowledge-work-plugins` repository, lists five situations in which it is meant to be used. They are preparing a monthly or quarterly P&L (profit and loss statement), closing the books when material variances need to be flagged, comparing actuals to budget, building a financial summary for leadership review, and looking up GAAP presentation requirements and period-end adjustments. The skill does not provide financial advice.